Prompt cache writes on the Claude API are billed above the normal input price. A 5-minute write costs 1.25x the input price, and a 1-hour write costs 2x. Cache reads use a multiplier that differs by model. On Claude Opus 5.5 (`claude-opus-5-5`) it is 0.05x, which gives $0.20 per million tokens. That model's list prices are $4.00 per million input tokens and $20.00 per million output tokens.